**Decision guide: does your practice need matter workspaces in the privacy-legal plugin?**

The matter-workspace skill belongs to the privacy-legal plugin (Privacy Counsel Plugin) in Anthropic's claude-for-legal repository. It separates each client's or engagement's context from all the others. Whether it applies depends on how many clients the practice serves.

**In-house, with one client.** The skill is not needed. Workspaces are off by default, and the plugin works from practice-level context, meaning the profile in the practice-level `CLAUDE.md`. If such a user runs the skill while `Enabled` is `✗` in the `## Matter workspaces` section of that file, the skill's instructions tell Claude to explain that workspaces are off and not to raise an error, because the disabled state is the expected one for in-house users.

**Private practice, with many clients.** Solo practitioners, small firms and large firms are the intended users, since context from one matter must not leak into another. Workspaces turn on for them during the cold-start interview, the plugin's first-run setup. Editing `## Matter workspaces` in the practice-level `CLAUDE.md` also turns them on.

**Configured as in-house but actually serving several clients.** The skill suggests running the interview again and selecting a private-practice setting:

```
/privacy-legal:cold-start-interview --redo
```

**Choosing a subcommand once workspaces are on.** Each matter is identified by a short name called a slug.

- To create a matter and run a short intake, use `/privacy-legal:matter-workspace new <slug>`.
- To see matters with their status and active flag, use `/privacy-legal:matter-workspace list`.
- To set the active matter, use `/privacy-legal:matter-workspace switch <slug>`.
- To archive a matter, use `/privacy-legal:matter-workspace close <slug>`.
- To detach from any active matter and work at practice level only, use `/privacy-legal:matter-workspace none`.